**What happens to data written after the upgrade if we go back?**

*Question:* Say we upgrade self-hosted Claude Managed Agents to 0.20.0, run it for three days, then change our minds. Do those three days survive a rollback?

*Answer:* Possibly not. The upgrade migrates the database schema, and there's no way to undo that migration. Returning to the earlier release might therefore mean restoring a database backup. A restore discards everything written since the backup was taken, which in your example includes all three days.

You'll also need the earlier release's pieces on hand, so hold on to the old archive, the old images and the old settings. Give the new release a copy of your settings and leave the originals intact.